**File IDs and cost in the Files API**

A file ID from the Files API, the part of the Claude API that stores uploaded files, makes each request smaller but not cheaper. The app sends a short ID in place of, say, a handbook PDF, yet the API still gives Claude the whole handbook for every question. As a result, the file counts as input tokens in each request, exactly as it would if the app had sent the file itself. The benefit of a file ID is a compact request, not a reduction in token usage.